**What goes in the parentheses for Skill, Agent and WebFetch rules?**

*I've written plenty of Bash and path rules for Claude Code. What specifiers do the skill, subagent and fetch tools take?*

Each of the three matches on something different:

```
Skill(deploy *)
Agent(Explore)
WebFetch(domain:example.com)
```

`Skill(deploy *)` applies to the Skill tool, which executes skills, and it matches on the skill name. `Agent(Explore)` applies to the Agent tool, which spawns subagents, and it matches on the subagent type. `WebFetch(domain:example.com)` applies to the WebFetch tool, which fetches content from a URL, and it matches on the domain, written after the `domain:` prefix.

All three are instances of the `ToolName(specifier)` format, so they work in `permissions.allow`, `permissions.deny` and the other places that accept permission rules.